**Q: My agent just hit `policy_denied` in an OpenShell sandbox. Before it writes any proposal, where is it supposed to get its evidence?**

It begins with the denial itself. The workflow in NVIDIA's OpenShell Policy Advisor guide (v0.1.2) opens by reading the denial response body and treating eight fields as evidence: `layer`, `method`, `path`, `host`, `port`, `binary`, `rule_missing` and `detail`.

Next, the agent fetches the current policy from `/v1/policy/current` on the sandbox-local policy API at `http://policy.local`. The third step is conditional: the agent fetches recent denials from `/v1/denials` if the response body is incomplete. Choosing the kind of rule and drafting the proposal come after these three steps.